A Compliance Access Key's secret cannot be recovered by reading an organization's effective settings, but its metadata can be read there. You get the key's `id` and `name`, its `scopes`, an `is_active` flag, the `created_at` and `expires_at` timestamps, and `created_by_id`, which names the creating user by ID and may be `null`. A `type` of `compliance_api_key` labels the record. These eight fields make up an `api_keys` entry in the effective organization settings response of Anthropic's Compliance API.